To get a running Zoom Meeting SDK demo out of a Docker image, the project is first copied into `/app`. A single build command then enters the `demo` directory, generates a `build` directory with CMake and compiles:

```bash
cd demo && cmake -B build && cd build && make
```

At container start, `CMD ["./demo/bin/meetingSDKDemo"]` launches the result. These steps come from the Dockerfile in the Meeting SDK Linux reference of the partner-built Zoom plugin, published in anthropics/knowledge-work-plugins.